The Usage and Cost API became legacy on October 29, 2026, when Anthropic released the Usage and Cost Analytics API in beta. The usage and cost report endpoints of the Claude Enterprise Analytics API became legacy at the same time. Anthropic stated that all of them remain supported, and its docs show how to migrate.